**Where does the admin set the time limit for tool call checks in Inference hooks? I can only find the one for prompts.**

That setting covers both. In Inference hooks for Claude Enterprise, prompts and tool call frames use the same verdict timeout. An administrator can choose any value from 1 to 10,000ms, and the default is 5,000ms.

When you size it, remember that it measures more than your handler's processing time. Opening the connection, the TLS handshake, sending the request and receiving the response all draw from the same budget. If your AI security server misses the deadline, the result is a webhook failure and the organization's failure handling setting applies. File frames are the exception and have their own timeout.